`SDKUserMessageReplay` is the message type in the TypeScript Agent SDK (`@anthropic-ai/claude-agent-sdk`) that represents a replayed user message. Its `type` is `"user"` and its `isReplay` field is always `true`. The `uuid` and `session_id` fields are required, as are `message` and `parent_tool_use_id`, while four further fields are optional.

```typescript
type SDKUserMessageReplay = {
  type: "user";
  uuid: UUID;
  session_id: string;
  message: MessageParam;
  parent_tool_use_id: string | null;
  isSynthetic?: boolean;
  client_composed?: true;
  tool_use_result?: unknown;
  origin?: SDKMessageOrigin;
  isReplay: true;
};
```